**I'm new to the Claude Code Migration Kit and just opened 05-survey-build.md. It has bracketed bits all over it. What do I have to fill in before I paste it?**

Four placeholders need values in that survey build prompt from Anthropic's kit. `[build command]` is the command that builds the whole project. `[module]` is your target's module granularity, the unit by which the error list gets sliced. `[fixer model]` names the model for the agents that write patches, and `[reviewer model]` names the model for the agents that review them. You don't pick those last two on the spot: both come from the Model plan that was signed off at the feasibility gate.